**Post-incident note: two exceptions that surfaced after a successful Claude API call**

A Java report generator built on the Anthropic Java SDK failed twice in one week. Both times `client.messages().create(params)` had returned normally, and the failure came later.

**First failure.** The code read an undocumented response property:

```java
Map<String, JsonValue> additionalProperties = client
    .messages()
    .create(params)
    ._additionalProperties();

JsonValue secretPropertyValue = additionalProperties.get("secretProperty");
```

This is the SDK's pattern for such properties, with `JsonValue` coming from `com.anthropic.core`. The value then went to `accept(...)` with a `JsonValue.Visitor`, an object with methods for the different JSON types. Only `visitBoolean` was implemented. A partial visitor is legal, since every unimplemented method delegates to `visitDefault`. That method throws by default, though, and a number arrived. The team overrode `visitDefault` so that the other types produce a result.

**Second failure.** A formatting step raised `AnthropicInvalidDataException`. One property in the response didn't match its expected type. By default the SDK accepts such a response without throwing and raises the exception only when code directly accesses the mismatched property, which here happened far from the request.

**Options reviewed.** The SDK can check upfront that a response is completely well-typed at three scopes:

- a single response object, with `validate()`
- a single request, with `RequestOptions.builder().responseValidation(true).build()`
- all method calls, with `responseValidation(true)` on `AnthropicOkHttpClient.builder()`

Since every response feeds a report, the team picked the client-level default.